Which model and which environment @Claude uses by default is settled by checking three levels in order: the overlay for the Slack channel (channel agent scope), the overlay for the Slack workspace (workspace agent scope), and finally the org-level agent. The earliest level that has set a value wins, and an empty field defers to the next. Anthropic's claude-tag-troubleshoot plugin, in its `config-guide` skill, lists this first-non-empty rule for both default model and default environment.